Domain proof is how you show, in the Claude Console, that you control the domain of a Sign in with Claude OAuth app (beta). You add the TXT record that the Console gives you to the domain's DNS and click **Check**. The result lasts: a domain that has been proven stays proven. It also reaches downward, so proving `example.com` covers `example.com` itself along with subdomains like `auth.example.com` and `app.example.com`. Allow time for the first proof, since a DNS change can take up to 48 hours.